The Spend Limits API, part of the Claude Enterprise Admin API (in public beta), can list, approve and deny spend cap increase requests, and it can also set limits. Large organizations commonly rely on this to route increase requests through their own ticketing instead of the in-product flow. The reason is a split that shows at scale: Owners hold the approvals while someone else usually holds the budget, so in-product requests can sometimes wait days for a decision.